Getting the most out of Claude Fable 5.1 on dense charts and other complex visuals depends on letting it inspect the material repeatedly, cropping and verifying as it goes. That calls for two things within the model's reach: the raw image or video files, and basic libraries for processing images, such as PIL and OpenCV. Put both in a container and run Claude Fable 5.1 as an agent that can access it.